The organization webhooks endpoints on Claude Platform accept an access token with the `org:admin` scope, the short-lived credential used to manage a Claude Console organization. Acceptance comes with a condition on workspace scoping: the token has to be scoped either to the default workspace or to no workspace at all. A token tied to any other workspace doesn't meet that condition, even though it holds `org:admin`.